A university department lets individual staff members look after Claude's setup in their own Slack channels. Before the new term, the administrator, Grace, wants to reconstruct who was handed which channel and whose responsibility was later withdrawn.

Two Compliance API activities in `GET /v1/compliance/activities` cover this. `ccr_channel_manager_added` records an org owner or admin assigning an organization member to manage the Claude-in-Slack configuration of one Slack channel, and `ccr_channel_manager_removed` records that assignment being taken away.

```
GET /v1/compliance/activities?activity_types[]=ccr_channel_manager_added&activity_types[]=ccr_channel_manager_removed
```

Both types carry `user_id` (the member's tagged ID), `slack_channel_id`, `slack_team_id` and `agent_id`, which is the channel's Claude agent (cagt_...) that the assignment is recorded against. Grace pairs additions with removals by `user_id` and `slack_channel_id`.